Some Claude requests on Google Cloud change models by changing the URL, because the model is part of the path segment `.../publishers/anthropic/models/{model}`. These requests send `anthropic_version` as a body field. They stream by calling a different endpoint, one ending in `:streamRawPredict`; otherwise the URL ends in `:rawPredict`. This is the format of the Agent Platform prediction endpoints used by Claude Models on Google Cloud (Google managed).